An agent that debugs factory-floor sensor scripts collects long log dumps, and its author wrote a function that deletes the oldest messages before each request. On Claude Fable 5.2, that function edits earlier turns. The thinking blocks after the edit become invalid, and the Messages API rejects the request by default.

The rule for a Claude Fable 5.2 harness is to keep the history append-only: add new turns at the end and leave what was already sent unchanged. No thinking is dropped that way, and the cache hit rate stays high.

Two Claude Platform features shorten the history without the invalid-thinking error, and they are the exceptions to the rule. One is context editing. The other is compaction, provided that it keeps no earlier turns after the summary. The author should remove the deletion function and use one of these.